Marisol leads a small team building a booking system, and her next job is a waitlist that will change the database layer, the API and the front end. She has not settled on a design, and the product owner's request leaves several questions open.

Her job matches what the README of the Feature Development Plugin (feature-dev), in Anthropic's claude-plugins-official repository, recommends the plugin for: new features that touch multiple files, features requiring architectural decisions, complex integrations with existing code, and features whose requirements are somewhat unclear. The plugin gives Claude Code a seven-phase workflow that explores the codebase, asks clarifying questions and designs an architecture before any code is written, which suits work of this kind. Marisol starts it with a description of the feature:

```bash
/feature-dev Add a waitlist for fully booked slots
```